**Q: Our experiment had a huge sample and the result came back statistically significant. That means it's big enough to matter, doesn't it?**

Not necessarily. The statistical-analysis skill in Anthropic's Data Analyst plugin separates two ideas. Statistical significance means the difference is unlikely to be due to chance. Practical significance means the difference is large enough to matter for business decisions. A difference can be statistically significant but practically meaningless, and the skill notes that this is common with large samples, which is the situation you describe. Your result speaks to chance, and it does not by itself show that the difference is large enough to affect a decision.